Raw files exported by laboratory instruments arrive as CSVs, Excel workbooks, text files and other types. To turn such files into standardized Allotrope Simple Model (ASM) JSON, or into flattened two-dimensional CSVs, a Claude user can add a skill built for that conversion. It is called Instrument Data to Allotrope and appears under the name `instrument-data-to-allotrope`.